**Can I tell real fixes from false positives when Claude Security findings get closed?**

You can, through `resolution_reason` on `claude_security_finding_updated` activities, which the Compliance API returns from `GET /v1/compliance/activities`. The field holds the categorized reason that a Claude Security finding was resolved, and it takes one of five values: `"false_positive"`, `"accepted_risk"`, `"fixed"`, `"duplicate"` or `"other"`.

To separate the two groups you asked about, keep the activities whose `action` is `"resolved"` and compare those marked `"fixed"` with those marked `"false_positive"`. The reason is set only when the action is `"resolved"`, so an activity that reopens a finding has none. The field is an optional string that can be null, so handle a missing reason in your code.